**Decision Guide: Choosing a Skill in Threads Insights - Automations.app**

Threads Insights - Automations.app is a Claude marketplace plugin of Threads analytics skills, each built for a particular job. This guide matches four of them to the question a team is asking, following the descriptions in the plugin's listing.

**If the question is what is working, or why overall performance changed,** the fit is `threads-account-audit`. It reviews the organic analytics of a Threads account, and it is meant for an account that is authorized.

**If analytics access has to be set up, or is not behaving as expected,** turn to `threads-api-readiness`. This skill prepares or troubleshoots authorized access to Threads API analytics. It also separates permission problems from data that is empty or unavailable.

**If posts collected views and likes but the team doubts that people really engaged,** use `threads-conversation-quality`. Its purpose is to assess whether Threads generated meaningful conversation rather than passive views or likes.

**If the team wants to try out a change,** choose `threads-content-experiments`. It designs a bounded organic Threads test, and the things it can test are hooks, topics, formats or calls to action.

A short way to sort the four is by what they look at. The audit examines the account as a whole, the readiness skill examines API access, the conversation skill examines the kind of response received, and the experiments skill plans a future test.